Batch API pricing on the Claude Platform is half the usual cost: the saving is 50%. The trade is time rather than quality, because results arrive within 24 hours and the quality cost is none. Anthropic counts batch processing among the free wins, its term for levers that cut spend without touching quality. The fit is any work that can wait up to a day for its output.